**Q: Am I right that Anthropic won't train on our nonprofit's data, and that our admin controls which tools get connected?**

Yes, with one qualifier. For Claude for Nonprofits, Anthropic says it doesn't train its models on your organization's data by default. It also says admins manage who has access and which connectors the organization is allowed to use. Anthropic frames these controls around the fact that nonprofits hold sensitive information about the people they serve. IT teams that want the security and compliance documentation can find it in the Anthropic Trust Center.